**Why does Model Builder split its work among several sub-agents? Is it to guard against untrusted input?**

Untrusted input isn't the reason given. The Model Builder managed-agent template in anthropics/financial-services says that its inputs come from trusted MCPs, so the split is about artifact isolation and re-verification. It uses a task-decomposition split across three leaf workers, which are the worker agents that each handle part of the job: `data-puller`, `builder` and `auditor`. Exactly one of them holds the `Write` tool, and that worker is `builder`. Re-verification falls to `auditor`, which re-checks ties and balances after `builder` has written `./out/model.xlsx`.